Before going on leave, a bioinformatician needs to pass a half-finished project to a postdoc. He did the work with Claude Science in Claude and has been copying code, results and package names into a folder one piece at a time.

An export gathers those pieces. To hand an analysis to a colleague, he asks Claude to export it. The export has four parts: a summary, the notebook, the package list and the results.

His input data files are not part of the export. If the postdoc needs the sequencing data that the analysis started from, the bioinformatician has to pass those files along separately.